**The reconfigure rule in Claude for Manufacturing**

A reconfigure, in the Claude for Manufacturing plugin, is an update to a plant profile that already exists. The profile is the `## Plant context` block where the onboarding skill records a plant's setup, and its contract, `config-profile.md`, states the rule in bold: "Reconfigure never wipes unrelated configuration." The contract illustrates the scope with a shift pattern change, which touches one site block. Configuration with no connection to that change stays as it was.